While her screenplay-coverage tool is being scored, a producer-turned-developer wants to keep asking Claude why last round's summaries missed subplots. She assumes that a helper agent must babysit the scoring to make this possible.

No helper is needed for that. In an interactive `/claude-api hillclimb` session, which improves a Claude-powered app against a fixed eval, a run can last minutes to hours, so the eval command goes into the background as a `Bash` call with `run_in_background: true` and a `timeout` covering the run. It is not wrapped in an `Agent` subagent. The main session stays available for her questions in the meantime, and a completion notification arrives when the runner exits. When useful, the main session can spawn the analyzer, which is the only subagent that the loop uses.